Shop staff answer a guitar store's live chat until closing time, after which Claude takes over any open conversation. The developer wonders how to pass along replies that a human typed, since Claude never produced them.

The Claude Messages API accepts earlier `assistant` messages from any author. The staff's answers can be written into `messages` as `assistant` turns between the customer's `user` turns, as in this Python request:

```python
import anthropic

message = anthropic.Anthropic().messages.create(
    model="claude-opus-5-6",
    max_tokens=1024,
    messages=[
        {"role": "user", "content": "Hi, is anyone there?"},
        {"role": "assistant", "content": "Hello!"},
        {"role": "user", "content": "Which strings suit a beginner?"},
    ],
)
```

The last message is a special case. A self-written `assistant` message in final position is a prefill, text that Claude continues. Claude 4.5 and earlier models accept a prefill unless the model is retired on the platform in use, and all other models return a 400 error. The handover above ends on the customer's turn.